Claude in Chrome, Anthropic's product for using Claude in the browser, accepts multi-step tasks that span several browser tabs. According to the announcement of its general availability, a user can hand over such a task and keep the conversation going in the Claude desktop, mobile, and web apps. An illustration in that announcement showed Claude matching three invoices to POs and flagging one for review.